Refusal of streamed calls by a model gateway affects all turns on a self-hosted Claude Managed Agents server for as long as streaming is on, regardless of reply length. This differs from gateway buffering, which makes only long replies fail. Try making the gateway accept streamed calls. Where that isn't possible, turn off streaming on the server, which needs raised read timeouts, the `gateway` provider, and `inference.gateway.streaming` set to `false`.